Passing `agent` in an update to a Claude Managed Agents (beta) scheduled deployment is how the deployment advances to the newest version of its agent. The value is the agent ID that the deployment already uses. The step is necessary because a scheduled deployment, which creates sessions on a cron schedule, holds on to its agent version even after the agent has been changed. Until that update is sent, the deployment remains on the earlier version.